**Q: With Anthropic's nonprofit plugin, will I need to tell Claude where our donor and grant files live every single time?**

No. The Claude for Nonprofits plugin includes a skill for mapping your organization. Claude asks where you keep each kind of record, such as donor data, grant files, finances, and policies. When memory is turned on, it saves that map for each person. It then offers to connect any tools it can't reach yet. Every other skill in the plugin reads the map first, so Claude knows where to look and you avoid pointing it to the same place for each task. The saving step depends on memory being on.